**Acceptance criteria: a log-investigation agent on the Claude API**

The feature is an agent that searches server logs through tools while an engineer watches a chat panel. It uses adaptive thinking, so Claude's reasoning reaches the application as thinking blocks. The criteria follow patterns from Anthropic's thinking examples and cookbook.

1. **Display order.** Given a streamed response, the panel shows the summary of Claude's thinking as it arrives and shows the answer after it. This is the order used in the example "Streaming thinking summaries".

2. **Silence is counted.** A silent step is a step in which the agent calls tools and says nothing to the engineer. The application keeps a count of these steps. The count is what triggers a reminder, as in the example "Reminding a quiet agent to send progress updates". The team picks the number of steps that it will tolerate.

3. **The reminder has a defined form.** When the count reaches the chosen number, the application sends a turn-scoped system message, meaning a system message whose scope is a turn, that asks Claude for a progress update.

4. **Thinking blocks go back correctly.** In every exchange that mixes adaptive thinking with tool calls, the application passes the thinking blocks back correctly. The reviewer compares this code with the cookbook recipe "Use thinking with tools".

Criteria 1 to 3 concern what the engineer sees. Criterion 4 concerns what the application sends to the Claude API.